Marta runs a small candle shop and already keeps her mailing list in Poptin. She wants Claude to help with the whole job of setting up and running her email campaigns, and she wonders whether one add-on can cover it and whether installing it will also hook up her account.

The Claude marketplace (claude.com/marketplace/plugins) lists a plugin for this called Email Campaigns - Automations.app. It provides 14 AI agent skills for email campaign setup and for managing email campaigns in Poptin, and the listing has an "Add to Claude" link.

Installing it does not link her account. The plugin is instruction-only, and Poptin has to be connected separately. Marta therefore has two steps: add the plugin for its 14 skills, and make the Poptin connection on its own.